After his employer moved everyone's Claude access to Google Cloud's Agent Platform, a mobile developer noticed things missing from the Claude panel in his editor. He can no longer speak his prompts aloud, the bars showing how much of his plan was left are gone, and he can't pick up a session he started in the cloud. He suspects a broken update.

Nothing is broken. When the Claude Code extension for VS Code runs on a third-party provider, meaning Amazon Bedrock, Google Cloud's Agent Platform, or Microsoft Foundry, features that need a claude.ai account aren't available. Plan usage bars, voice dictation, and resuming cloud sessions are among them. He can still check consumption: typing `/usage` in the prompt box on a third-party provider shows the current session's cost and token usage.